**What's the smallest valid body for `POST /v1/user_profiles`?**

I'm prototyping on the Claude API and haven't decided which customer fields to pass along.

**Answer:** An empty JSON object works:

```json
{}
```

Every field is optional, and you need no identifying information about the end customer either to create a user profile or to use it afterward. A user profile is what lets Anthropic tell that customer's requests apart from others under your organization, and the response returns it with its `uprof_` ID. One default is worth knowing: because this body has no `access_type`, the result is an `application` user profile. That is the type for end customers who use your product.